`ClientBuilder::from_env().max_retries(0).build()?` produces an Anthropic Rust SDK client with retries disabled for all requests. The same `max_retries()` method can be chained onto a single Claude API call, before `.await`, to set the number for that request alone. Without any configuration, the SDK (beta) retries certain errors up to two times.

```rust
// Default for all requests:
let client = ClientBuilder::from_env().max_retries(0).build()?;
// For one request:
let message = client.messages().create(params).max_retries(5).await?;
```